**Qlane plugin for Claude: it's just one component for reading bug reports, right?**

No, the Qlane plugin for Claude includes three components: `bugs`, `setup-env` and `test-local-changes`. Reading results is the job of `bugs`, which shows what Qlane found on a pull request or a recent test run. The other two cover different stages of the work. The `setup-env` component sets up Qlane testing for a repository, and `test-local-changes` tests uncommitted local changes before a pull request is opened. Qlane itself is described in its Claude marketplace listing as AI QA (quality assurance) that runs an app in a browser on every pull request.